**Caching on the last block worked nicely in our Claude chat until one turn appended 20 blocks, and that request read nothing. We didn't edit any history. Why?**

The turn outran the lookback window. Claude prompt caching examines at most 20 positions per `cache_control` breakpoint, counting the breakpoint as the first, so a lone breakpoint on the final block keeps hitting only while each turn adds fewer than 20 blocks. Suppose the previous request wrote its entry at block 15 and the new one has its sole breakpoint on block 35. The system checks blocks 35 through 16, finds nothing, and stops, with block 15 one position beyond reach. Unedited history doesn't help there. A second breakpoint at block 15 would have started another window and found the entry.